Before the day begins, a portfolio team can receive a single page, by email, in Slack, on a dashboard or in another preferred channel, with market updates ordered by position size and move. The page comes from a scheduled overnight task that compiles news, broker commentary, pre-market moves, portfolio-company updates and model changes affecting the book. Anthropic's guide "The AI Investment Firm" presents this as Claude's use case "Generating a morning brief, ranked by exposure."